After a rollout of end-customer attribution, every Claude API call may return successfully while some traffic remains unattributed. Two causes are an intermediary such as a proxy or gateway stripping the header and a forgotten code path never setting it. Your own request logs reveal omissions on the sending side only. For another view, ask your account team what proportion of end-customer requests include the value. The response body can't settle the question, because it doesn't echo the user profile ID.